**`content` and `path`: body of Create a Memory (Amazon Bedrock, beta)**

`content` and `path` are the two body parameters of the Claude API's beta Create a Memory endpoint on Amazon Bedrock, which creates a memory (a text document) inside a memory store. `content` has the type string or null and carries the UTF-8 text of the new memory. `path` is a string and gives the location of the new memory in the store. A JSON body with both looks like this:

```json
{
  "content": "content",
  "path": "/P"
}
```